Priya has taken over a half-finished browser video app for a language school. Before estimating the remaining work, she wants a checklist of everything that can happen during a call that her code might need to react to.

The app uses the Zoom Video SDK for Web, and a ready list exists in the event-handling guide of the partner-built Zoom plugin, kept in Anthropic's knowledge-work-plugins GitHub repository. Its event reference table covers 19 client events in ten categories: Session, Participant, Video, Audio, Share, Chat, Recording, Transcription, Device and Network. Each row gives the event name, its category and when it is triggered. Audio has four entries; Participant, Video and Share have three each; the other six have one each.

Priya can subscribe to any of them with the same pattern:

```javascript
client.on('event-name', (payload) => {
  // Handle event
});
```